Two colleagues at a design agency, Jun and Odette, disagree over syntax. Jun lists a command's permitted tools on one line, Odette puts each on its own line, and each suspects the other's file is broken.

Both forms are valid. In a Claude Code slash command, the `allowed-tools` frontmatter field, which restricts or specifies the tools the command can use, accepts either a string or an array of strings. The plugin-dev plugin's frontmatter reference shows three formats. A single tool is written this way:

```yaml
allowed-tools: Read
```

Jun's comma-separated list looks like this:

```yaml
allowed-tools: Read, Write, Edit
```

Odette's version is a YAML array with one item per line:

```yaml
allowed-tools:
  - Read
  - Write
  - Bash(git:*)
```

The last item there allows Bash only for git commands.